**Q: Is there a toggle that lets Claude API usage spill over to the card on my Claude Team subscription when the pooled credits are gone?**

That route doesn't exist. API usage in a Claude Console organization linked to a Max, Ultra, or Team plan is never charged to the Claude plan. With no credits left, requests stop until the next monthly API credits come in.

To keep building sooner, go to the Billing page in the Console, `platform.claude.com/spending/billing`, and either purchase credits or turn on auto-reload. Auto-reload adds credits to the purchased balance, which is separate from the credits your plan includes. It watches only that purchased balance, so it reloads when the balance reaches your threshold even if included credits remain.